An invoice-sorting service has its customers pay for their own Claude usage. One night a batch of calls is turned away before any reply begins. The developer wonders whether the customer was charged, and the logs hold only the word "failed."

Under linked billing, the Claude Platform OAuth feature (in beta) that charges a request to a customer's Claude organization, a request that the Claude API refuses before Claude starts a reply bills no one. Neither the customer nor the service pays for those calls.

The logging does need work. For every refused request, the service should record the whole `error.message` and the request ID. On `/v1/messages` the ID is in the `request-id` header. On `/v1/chat/completions` it is in `x-request-id`, except for a `401` for an access token, which uses `request-id`. Anthropic support needs that ID for refusals the developer can't explain.